Sending messages to Claude and counting tokens directly from an iPhone or Mac app calls for an authentication method made for that setting. On the Claude API, the method for iOS and macOS apps is App Attest. Plan the app's features around its reach, which consists of Messages and token counting within a single workspace of your organization.